**Decision Guide: Choosing a Users Endpoint in Anthropic's Organization API**

Four operations in Anthropic's organization API deal with an organization's members: List Users, Get User, Update User and Remove User. All four sit under `/v1/organizations/users`. The situations below show which one fits a given task.

**You want to see who belongs to the organization.** Call List Users with `GET /v1/organizations/users`. Its path has no user ID, and it lists the organization's members.

**A member should stay, but in a different role.** Choose Update User, which updates a member's organization role. The method is `POST`, and the path identifies the member: `POST /v1/organizations/users/{user_id}`, where `{user_id}` stands for that member's user ID.

**You need one particular member.** Get User is the operation for retrieving a single member by user ID.

**A member should leave the organization.** Remove User is the operation for this, but consider first whether anyone else belongs to the organization. An attempt to remove the sole member produces the `cannot_remove_last_member` error, which has HTTP status 400 and means that the user is the organization's only member. Another member has to be added before this one can be removed. In that error, `details` is a `CannotRemoveLastMemberErrorDetails` object containing `error_code: "cannot_remove_last_member"`.